Olu must tell his manager that one of Claude's built-in tools cannot run at all on the finance team's machines. His first attempt was to add a strongly worded ban to the rules that guide Claude's approval decisions.

That ban sits in `autoModeRules`, the key of Claude Desktop on 3P (third-party mode, since version 6.28899.2) that tells Auto mode what the organization trusts, blocks and allows. Auto mode is the mode where Claude decides which actions need approval. The key is not a boundary, because a model applies its rules. That holds for every list in it, including `hard_deny`, which names actions blocked even when the user asked for them.

To block a tool for certain, administrators use a different key, `disabledBuiltinTools`. Olu moves the ban there and keeps `autoModeRules` for describing trusted hosts and steering approval decisions.